A banker preparing for a pitch once received a 28-page industry study when he needed eight pages, and it left out the private companies he cared about. To avoid a repeat, he looks at how the `sector-overview` skill in Anthropic's anthropics/financial-services repository begins. Its first step, Define Scope, settles five things:

- **Sector or subsector**: which industry, and how narrowly it is defined.
- **Purpose**: client report, internal research, pitch material or idea generation.
- **Depth**: a high-level overview of 5-10 pages or a deep dive of 20-30 pages.
- **Angle**: a neutral landscape or a thematic thesis, such as "AI infrastructure buildout".
- **Universe**: public companies only, or private ones included.

For his case the answers are pitch material, a 5-10 page overview, a neutral landscape and a universe that includes private companies.